**Q: I set the Microsoft 365 connector's default restriction to No restriction, which should enable everything. Claude still can't send Teams messages. What gives?**

No restriction doesn't enable everything. If a Teams write tool is blocked by default, changing the connector's default restriction to No restriction doesn't turn that tool on.

The Teams write tools launched in September 2026. In organizations that added the connector before then, admins can set each Teams write tool individually in Organization settings > Connectors, within "Microsoft 365". Choose a setting there for each tool you want: `teams_send_chat_message`, `teams_send_channel_message`, `teams_reply_channel_message`, or `teams_create_chat`.